A quality manager at a plastics molding plant spends Friday afternoons assembling reports by hand. His colleague in purchasing spends the same hours writing to suppliers, and the sales desk is behind on pricing for customers. Neither wants to move to new software.

Anthropic's Claude for Manufacturing addresses all three kinds of document. It is a Claude plugin that drafts quotes, quality reports, and supplier requests, and it does so from the systems the company already runs. The plugin contains 17 skills and four connectors; the connectors link Claude to Autodesk Fusion, Infor, Microsoft 365, and Oracle NetSuite.

What Claude produces is a draft. The skills are built to end with a person's review before work reaches a customer or supplier. The plant can install the plugin on a Team or Enterprise plan.